# Code review: an evaluation job marked for a customer

A pull request adds an internal prompt evaluation to a product that uses Linked billing, the beta feature of Claude Platform OAuth that bills Claude API usage to a customer's linked Claude organization. The job sends Acme's user profile (the record that stands for that customer) in the `anthropic-user-profile-id` header, sends the `user-profiles-billing-2026-10-01` beta header, and includes this field in each request body:

```json
{
  "billing_policy": { "bill_to": "user_profile" }
}
```

**Comment 1 (blocking): Acme didn't direct this usage.** An app may bill a customer only for Claude usage that the customer and their users cause in the product. Our testing, our evaluations, and work for other customers are excluded. The Claude API has no way to check this, so a successful response doesn't make the charge acceptable. The responsibility is ours, and we accepted the Linked Billing Beta Terms when we created the app. Change the field, or remove it:

```json
{
  "billing_policy": { "bill_to": "self" }
}
```

This fix assumes that Anthropic hasn't limited our organization to billing customers.

**Comment 2: the batch variant can't bill Acme anyway.** The description proposes moving the job to Message Batches, which can't bill a customer. Claude Managed Agents can't either. Customer billing works on `/v1/chat/completions` and on `/v1/messages`, apart from requests with billable code execution.

**Comment 3: billing Acme doesn't borrow Acme's capacity.** The description says that this spares our rate limits. A customer-billed request still runs in our organization, under our rate limits, usage tier, model access, service tier, data retention, and encryption keys.